**Q: Claude Code request failed on Agent Platform, model unavailable. Fastest fix without quitting the session?**

Change the model from inside the session with the `/model` picker:

1. Run `/model`.
2. Highlight a model that is available in your Google Cloud project and region.
3. Press `s` to switch the current session to it.

These steps apply when Google Cloud's Agent Platform (formerly Vertex AI) rejects your model as unavailable and the request fails instead of Claude Code switching for you. That happens, for instance, when you have no fallback model chain and the session is on a pinned model or still on the specific Opus or Sonnet version you passed to `--model`.